Enrolling children, prisoners, pregnant women, employee volunteers, cognitively impaired people or anyone who lacks consent capacity, including the mentally ill, brings extra content into a clinical trial protocol. If appropriate, the writer justifies their inclusion and the recruitment strategy, sets out safeguards to protect them, and consults OHRP guidelines in choosing the study population. These groups form a non-exhaustive list of "vulnerable participants" in Section 5.5 of the NIH/FDA protocol template that comes with Anthropic's Clinical Trial Protocol skill.